Every member of a trial's study staff must have ICH-GCP good clinical practice training, and every investigator and coordinator attends the site initiation meeting. Staff are also trained on the protocol itself (its procedures, eligibility, endpoints and safety), on the electronic data capture system used for eCRFs (electronic case report forms), and on how to administer the intervention, which applies especially to devices. This list forms the Training part of Section 10.8 in the clinical-trial-protocol skill, which Anthropic publishes in its GitHub repository anthropics/healthcare.